**I'm new to Claude Code plugins. People keep mentioning "marketplaces". What are they, and how do I hook one up?**

A marketplace is a catalog that Claude Code installs plugins from. You can add one from a git repository, a URL, or a local path. Inside a running Claude Code session, type:

```text
/plugin marketplace add <source>
```

From your shell, without starting a session, the equivalent is:

```shell
claude plugin marketplace add <source>
```

As an example, `anthropics/claude-plugins-official` is the source for the official marketplace. To confirm that the add worked, run `/plugin marketplace list` in a session. A successfully added marketplace shows up there.